# Briefing for reviewers of models built with `creating-financial-models`

**Subject.** This briefing covers the standards, checks and warnings declared by `creating-financial-models`, a custom financial modeling skill in Anthropic's claude-cookbooks repository.

**How models are to be built.** The skill sets five modeling standards. Formatting and structure are consistent, and assumptions are clearly documented. Inputs, calculations and outputs are kept separate. Models include error checking and validation, along with version control and change tracking.

**How value is to be judged.** Its valuation principles call for multiple valuation methods so that results can be triangulated, appropriate risk adjustments, consideration of market comparables, validation against trading multiples, and clear documentation of key assumptions.

**How risk is to be handled.** Key risks are identified and quantified, scenarios are weighted by probability, and extreme cases are stress tested. Correlation effects are considered and confidence intervals are provided.

**What is checked automatically.** The skill says its model performs these checks:
1. Balance sheet balancing checks
2. Cash flow reconciliation
3. Circular reference resolution
4. Sensitivity bound checking
5. Statistical validation of Monte Carlo results

**What the skill warns about.** By its own account, a model is only as good as its assumptions, and past performance is no guarantee of future results. Market conditions can change rapidly, and changes in regulation or tax may affect the results. The skill requires professional judgment for interpretation and does not replace professional financial advice.